Attribution by participant type, not by name, is how Claude is told to credit quotes in a user research synthesis. Quotes are meant to appear often, on the grounds that "Quotes are powerful evidence." Both points, the generous use of participants' words and the way they are attributed, come from synthesize-research, the skill for making sense of user research in the product-management plugin from Anthropic.